**A teammate told me server-side fallback is an Opus-only thing. We mostly use Sonnet. True?**

Your teammate is mistaken. Server-side fallback, the beta Messages API feature that retries a refused request on another Claude model inside one call, covers four model families:

- Fable: `claude-fable-5-2`, `claude-fable-5-1`, `claude-fable-5`
- Mythos: `claude-mythos-5-2`, `claude-mythos-5-1`
- Opus: `claude-opus-5-6`, `claude-opus-5-5`, `claude-opus-5`
- Sonnet: `claude-sonnet-5-6`, `claude-sonnet-5-5`

If your requests go to `claude-sonnet-5-6` or `claude-sonnet-5-5`, you can use it by sending the `server-side-fallback-2026-07-01` beta with each request. For a model outside these ten, use client-side fallback, where the SDK performs the retry.